**Q: The Things extension for Claude Desktop has just one search tool, correct?**

It has three. The Things (AppleScript) extension, which links Claude Desktop with the Things task manager through AppleScript automation, includes `search_todos`, `search_advanced` and `search_items`. All three appear in the tool list on its Claude marketplace page.

Besides the search tools, the extension has one called `show_item`, the only tool in the list whose name starts with `show_`. These four are among the 21 tools the extension provides, and the others are named with `add_`, `get_` or `update_` prefixes.